# Briefing: rule R5, required pedagogical infrastructure

**Subject.** The English language arts (ELA) reference of `k12-lesson-differentiation`, an Anthropic agent skill for Claude for Teachers, applies eight rules to every differentiated lesson. The output is one teacher plan plus three student materials, one per tier (below, at and above level by default). Rule R5, "Required pedagogical infrastructure," names four elements that every such lesson must include.

**1. Formative check.** This is a concrete prompt, given mid-lesson or at the end, that gauges readiness. A tiered exit ticket satisfies the requirement, while an instruction to "monitor students" does not. It belongs in the teacher plan and in the per-level student materials.

**2. Anchor activity.** Early finishers get a standard-aligned task that is not busywork. It should connect to the lesson's ELA strand, as independent reading or a writer's notebook extension would. The wording is student-facing, is written in `shared.anchor_activity`, and is printed on all three student materials as well as appearing in the teacher plan. R5 treats an anchor activity that exists only as a description in the plan as a failure.

**3. Flexible-grouping language.** The teacher plan ties tier assignments to evidence from this particular lesson. It states explicitly that they can be revised on the basis of formative check results. Static reading-level tracks do not meet the rule.

**4. Per-level misconception or common error notes.** For each tier, the teacher plan gives three things: the common errors specific to that tier, a teacher prompt, and a signal for pulling a small group. Reading lessons call for comprehension errors, and writing lessons call for craft or structure errors.

**Placement at a glance.** The check and the anchor activity reach both teacher and students, while grouping language and error notes stay in the teacher plan.